Keeping an unknown value as a plain string, instead of raising an error, is the right way to parse certain fields of the Claude Tag API (beta, Claude Enterprise organizations only), because new values can appear at any time. For an unfamiliar error code, fall back to the HTTP status. The fields concerned are `error.details.error_code` and the `type` of a domain entry's action, a credential's authentication, a Bundle target, a setting's source, a reply mode, or a guest policy.